The `computer_toolset_20260801` toolset, the current form of the Claude API computer use tool, accepts no display width or height. Image sizing therefore falls to the application that runs Claude's actions. Both full screenshots and the images produced for the `zoom` member must already be within the image size limits of the model in use when they are returned. The API will not shrink them. If a `tool_result` block, the block that answers one of Claude's tool calls, holds an image that is too large, the API rejects that image with a validation error.